An escape-room company has one agent that invents puzzles and another that checks whether they can be solved. The handoff is a script in the first agent's sandbox that calls the Claude API, and it is on the team's list of calls to move out of its Claude Managed Agents (beta) `limited` cloud sandbox.

Multiagent orchestration can replace calls that pass work between agents, but it is optional and has two conditions. The agents must be able to run in the session's organization, the one that runs the session. They must also be able to safely share one sandbox, its files and its vault credentials.

If the checker has to stay in another organization, or shouldn't share those files or credentials, choose another replacement: a narrow custom tool that the application runs and whose input it checks, or calls from your own machine, CI or servers.